**My main agent occasionally needs some simple log-scanning done. How do I hand that to a less expensive model without wrecking prompt caching? We may move to Managed Agents later, if that changes things.**

Delegate the scan to a subagent, meaning a separate agent spawned for the sub-task, and run that subagent on the cheaper model. Keep the main agent loop on one model throughout.

The reason is that switching models mid-session invalidates the prompt cache on the Claude API. Changing the main loop's model for the log scan would trigger that invalidation, while a subagent leaves the main loop's model unchanged.

The pattern carries over if you migrate. On Managed Agents, such a subagent is a `multiagent` roster entry.